**Once Claude has a zoomed-in crop of a scanned form field, what exactly is it measuring?**

It measures the edges of the entry area, the line, box or blank space where text goes. In Approach B (Visual Estimation), the method for scanned or image-based PDFs, the pdf skill's FORMS.md in the anthropics/skills repository tells Claude to examine each cropped image and identify three things:

1. The exact pixel where the entry area begins, after the label.
2. Where the entry area ends, before the next field or the edge.
3. The top and bottom of the entry line or box.

These readings are positions within the crop, so Claude next converts them back to full-image coordinates by adding the crop's offset.